Every night, Amara's configuration job at a university research lab reapplies the desired settings for all the services the lab uses. She worries that telling her Claude organization to switch on activity recording when it is already on will fail the job, so she has been sketching guard logic to skip the step.

That guard is unnecessary. On the Claude API, a request to `POST /v1/organizations/compliance_settings` that sets `state` to the value it already holds succeeds, and the Compliance Settings resource is left unchanged. Her job can send the same body on each run:

```json
{"state": {"type": "enabled"}}
```

If the Compliance API is off, the call turns it on and begins capturing organization activity events. If it is already on, the call succeeds and changes nothing. The same rule applies to `disabled`: sending it while the Compliance API is already disabled succeeds without altering the resource.